# Deciding who pays for each request with Linked billing

Linked billing (Claude Platform OAuth, beta) separates two questions for each Claude API request: whose usage it counts toward, and who is charged.

**Whose usage is it?** Send every request for a customer as your operator service account, your back end's own identity, with the customer's user profile ID in the `anthropic-user-profile-id` header. SDKs set the header from their user profile parameter, which is `user_profile_id` in Python. The request then counts in that profile's usage regardless of the payer.

**Who is charged?** You make that choice per request, and the payer can be the customer or you. One exception applies: if Anthropic has limited your organization to billing customers, the customer has to be billed.

**To charge the customer,** all three of these are needed:

- The header names the user profile that holds the customer's connection, created when they approved your app.
- The body sets `billing_policy` to `{"type": "billing_policy", "bill_to": "user_profile"}`.
- The request sends the beta header `user-profiles-billing-2026-10-01`.

**What does that choice guarantee?** With `bill_to` set to `"user_profile"`, only two outcomes exist. The Claude API bills the customer, or it refuses the request. The charge never falls back to you. For `/v1/messages`, the reason for a refusal is the code in `error.details.error_code`.

**What does it not guarantee?** The API won't catch a mix-up between linked customers. Naming a different linked customer's profile causes Anthropic to bill that customer's organization, with no error. Confirm the profile ID on each request, including while testing, since a test customer pays real money just as any other customer does.